**Create Service Account and List Service Accounts (Claude API, beta)**

Create Service Account and List Service Accounts are the two operations on the service account collection path in the Claude API beta reference:

```
POST /v1/organizations/service_accounts
GET  /v1/organizations/service_accounts
```

The first creates a service account, and the second lists service accounts. Both need an OAuth access token with the `org:admin` scope, from `ant auth login --scope org:admin` or a workload identity federation rule. Neither accepts an Admin API key.